**The `advisor` setting and its neighbors**

`advisor` gives a Claude Managed Agents agent (beta) a model to consult for guidance. Unlike `workflows` and `subagents`, which share the `multiagent` block with it, it has no list of agents. When enabled it needs a `model`:

```json
{
  "multiagent": {
    "type": "multiagent_20261001",
    "advisor": { "type": "enabled", "model": "claude-opus-5-6" }
  }
}
```

Each of the three settings is enabled or disabled on its own. Advisor models and the `multiagent_20261001` type are not available on Amazon Bedrock.